**Q: What is a product-legal skill supposed to do if the claude-for-legal currency watch is old?**

The product-legal plugin's `references/currency-watch.md`, a list of fast-moving legal areas, tells any skill that reads it to check the last-verified date first. If that date is more than 90 days old, the file counts as stale and each entry must be verified before anyone relies on it. The prescribed message is: "The currency watch was last verified [date] — [N] months ago. I'm using it as a checklist of areas to search, not as a source of current status." The file's reasoning is that a stale watch list is worse than no watch list, because it looks current while being wrong.